**Giving a team a workspace and keyless GitHub Actions access**

*Which Anthropic Terraform resources do I combine so that a team's workflows can reach the Claude API with no stored secret?*

You need five resources, applied with an `org:admin` credential:

- `anthropic_workspace` creates the team's workspace.
- `anthropic_service_account` is the identity that CI acts as.
- `anthropic_workspace_service_account` gives it a role in the workspace.
- `anthropic_federation_issuer` registers GitHub's OIDC issuer, whose signing keys come from OIDC discovery.
- `anthropic_federation_rule` sets which runs may act as the account.

```hcl
resource "anthropic_workspace" "research" {
  name = "research"
}

resource "anthropic_service_account" "ci" {
  name = "research-ci"
}

resource "anthropic_workspace_service_account" "ci" {
  workspace_id       = anthropic_workspace.research.id
  service_account_id = anthropic_service_account.ci.id
  workspace_role     = "workspace_developer"
}

resource "anthropic_federation_issuer" "github" {
  name       = "github-actions"
  issuer_url = "https://token.actions.githubusercontent.com"
}
```

With the rule added, a matching run exchanges its OIDC token for a short-lived access token that acts as the service account in the workspace.